Counting how often a Claude Managed Agents agent consults its advisor (a stronger model available mid-turn) and reading what the advisor said takes two checks on the session's events. The field differs between them: the start of a consultation is matched on `agent_name`, and the delivered advice on `from_agent_name`. This Python SDK loop runs against an already created `session`:

```python
BETAS = ["managed-agents-2026-04-01"]
consultations = 0

with client.beta.sessions.events.stream(session.id, betas=BETAS) as stream:
    for ev in stream:
        if ev.type == "session.thread_created" and ev.agent_name == "anthropic.advisor":
            consultations += 1
            print(consultations, ev.session_thread_id)
        elif ev.type == "agent.thread_message_received" and ev.from_agent_name == "anthropic.advisor":
            print(ev.content)
        elif ev.type == "session.status_idle":
            break
```

The beta method that supplies these events is `client.beta.sessions.events.stream`.